Law&Company implemented a Retrieval Augmented Generation (RAG) system for its AI legal assistant SuperLawyer, which lets Claude reference relevant legal data before responding. Anthropic's case study explains that minimizing AI hallucination was crucial for the South Korean company because the work involves citizens' fundamental rights. According to the case study, Claude's function-calling capabilities also help organize information in the sequence that each unique user request needs.